**How does my console app know about the Anthropic package if the source file never declares it?**

*I thought a C# program for the Claude API had to name its dependency with a `#:package Anthropic@*` line.*

In a standard console project, the project file carries the dependency. `dotnet new console` creates the `.csproj`, and `dotnet add package Anthropic` adds the reference to the Anthropic C# SDK. Your code then goes in `Program.cs`, and `dotnet run` executes it.

```bash
dotnet new console
dotnet add package Anthropic
# edit Program.cs
dotnet run
```

The `#:package Anthropic@*` directive has no job left to do here. It belongs to .NET file-based apps, and in a file compiled through an existing `.csproj` it breaks the build with `CS1024: Preprocessor directive expected`.